**Side-by-side comparison: listed agent, self copy or inline agent**

When a lead agent in Claude Managed Agents (beta, header `managed-agents-2026-04-01`) needs help, the helper can come from three places. The lead is the agent that the session runs. The settings below are part of a `multiagent` block of type `multiagent_20261001`, which Amazon Bedrock does not accept.

| Helper | How it becomes available | What to know about its configuration |
| --- | --- | --- |
| Predefined agent referenced by ID | Created earlier, then listed in `predefined_agents` | Runs with its own model, system prompt, tools, MCP servers and skills |
| Copy of the lead | `{"type": "self"}` in `predefined_agents` | Receives the session's agent configuration overrides, as the lead does |
| Inline agent | Defined when work is handed out and never saved | Uses the lead's model, tools, MCP servers and skills |

Choose an agent referenced by ID when the helper needs a tool or model that the lead lacks. An inline agent cannot supply one, because it draws those from the lead.

Choose a self copy when overrides passed at session creation should carry over to the helper. Those overrides do not affect entries referenced by ID.

Inline agents need no listing. They are enabled by default under both `subagents` and `workflows`, each with its own switch. `subagents.inline_agents` governs whether the lead can define one while delegating. `workflows.inline_agents` governs whether a dynamic workflow, a program that runs many agents in the background, can define them, and the workflow writes each one's system prompt. A lead with two listed specialists can therefore still delegate to an inline agent until `subagents.inline_agents` is turned off.